**The `case_id` query parameter**

`case_id` is an optional string query parameter of `GET /v1/compliance/review/notices` (List Review Notices) in the Claude API's beta Compliance API. It takes a case ID of the form `rvc_...` and returns only the notices whose `case_ids` field includes that case. If the API key can't read the case, the endpoint returns an empty list.

```bash
curl "https://api.anthropic.com/v1/compliance/review/notices?case_id=$CASE_ID" \
    -H 'anthropic-version: 2026-10-21' \
    -H "Authorization: Bearer $ANTHROPIC_API_KEY"
```